An eval of a Claude app with around 150 or more cases can support three slices: train for the analyzer to read, validation for picking the winning round, and test held until the end. For most evals that extra bookkeeping isn't worth it, and a two-way train/test division is the default. Small sets stay whole and yield directional scores. In hill-climbing with the claude-api skill, case count drives this choice of prompt-set split, under one guideline: use the lightest structure whose held-out score can be trusted.